A surprisingly small input count on a Claude Managed Agents (beta) session can mean that much of the input came from the prompt cache. In this `usage` excerpt, 20,000 tokens were cache reads and only 5,000 were uncached:

```json
"input_tokens": 5000,
"output_tokens": 3200,
"cache_read_input_tokens": 20000
```

Cached reads and cache creation each have their own field, `cache_read_input_tokens` and `cache_creation`. What remains, the uncached input summed over all model calls, is reported as `input_tokens`, while everything the model calls produced is totaled in `output_tokens`.